Seven months was the time it took to rebuild a construction company's project management system that was 20 years old, by Anthropic's account. Anthropic cited the rebuild to illustrate the sophistication of Claude deployments delivered by partners in Japan and Korea, and credited the work to one of the launch partners of its reseller program for the Claude Partner Network.